Tenant usage keys (beta) in Claude for Government are meant for tenant administrators, and for teams that want usage and estimated cost for several organizations inside their own tools. They are not the right choice in three cases: figures for just one organization, figures broken down by member, and figures broken down by hour. Each of those needs is met by calling the Analytics API with an organization's key.